An empty list with no error and no warning is what a mail-reading skill gets back when it searches a Gmail label by ID, and that output cannot be told apart from an empty label. The skill would only be doing what the Gmail connector's documentation instructs: use IDs, not display names, and obtain them from `list_labels`. This silent failure is recorded as Trap 1 in the Gmail inbox traps guide of Anthropic's Small Business plugin.